**I'm an engineer curious about what the Claude Code team values when it builds out its staff. What did its director say she looks for?**

Fiona Fung, Director of Engineering for Claude Code and Claude Cowork, said at Code w/ Claude SF 2026 that she had indexed heavily on two profiles for the Claude Code engineering team. The first was creative builders with product sense, people who are deeply curious and passionate about shipping products that solve problems. The second was engineers with deep systems expertise. On joining, she noticed the team was missing experts with systems backgrounds, which it needed when building Claude Code on the Web to ensure Claude could run everywhere. She weighted raw throughput less, saying the models handle that.